**My manager thinks retrieving similar examples only nudges accuracy by a point or two. True for classification with Claude?**

The published result is much larger. The approach uses a vector database to run similarity searches over a dataset of examples and retrieves the most relevant ones for each query. It has been shown to improve classification performance from 71 percent accuracy to 93 percent accuracy. Anthropic's classification recipe describes it in detail: https://platform.claude.com/cookbook/capabilities-classification-guide.

For support ticket routing on the Claude API, the technique fits when tickets are highly variable and enough examples won't fit in one prompt. To see what it does for your tickets, run your own test cases through your classifier (say, on `claude-haiku-5-5`) and compare the accuracy against your thresholds.